Adding audio to the Zoom Phone Audio Library does not go through one shared write scope. An app that calls "Add an audio item for text-to-speech conversion" uses the granular OAuth scope `phone:write:audio`, or its suffixed forms `phone:write:audio:admin` and `phone:write:audio:master`. An app that calls "Add audio items" uses `phone:write:batch_audios` instead, which likewise appears as `phone:write:batch_audios:admin` and `phone:write:batch_audios:master`. The distinction is recorded in `granular-scopes.md`, part of the OAuth skill in the partner-built Zoom plugin for Claude.